`clearAt` and `outputConfig` in PHP, spelled `clear_at` and `output_config` in Ruby, exist only on `BetaSystemMessageParam` in the Claude API SDKs for API version `2026-10-21`. The two languages treat the other roles differently. PHP's `BetaMessageParam::with()` drops both fields when the role is user or assistant. Ruby SDK v2 raises a `NoMethodError` if either method is called on a user or assistant message, where the earlier version returned `nil`.